A platform engineer at a logistics firm wanted to try the same assistant on Modal and then on Vercel, and she wondered whether she would have to write its configuration twice. In the anthropics/claude-quickstarts repository she does not. The file `managed-agents/self-hosted-sandboxes/webhook-demo/agents/webhook-demo.md` defines one demo agent that all five webhook-started self-hosted sandbox providers share: `cloudflare-containers/`, `cloudflare-worker/`, `daytona/`, `modal/` and `vercel/`.

The providers also share one self-hosted environment, declared in `environments/webhook-demo.yaml`, which is a work queue that the deployed provider drains. With the `ant` CLI 2.0 or later, she creates both from the `webhook-demo` directory:

```sh
ant apply .
```

She then follows the README of whichever provider she deploys, which tells her where the environment's `env_...` ID goes and how to start a test session.